A mobile developer asks Yusuf, her team's infrastructure lead, what happens if her all-day Claude Code session hits his maximum session length while she is at lunch or mid-task.

Yusuf's runners serve a Claude Code self-hosted environment (public beta on Team and Enterprise plans) and run v2.1.260 or later. When a session reaches `--kill-session-after-min`, a grace window opens, 15 minutes by default. The outcome depends on the session's state:

* **Waiting on its user**: the runner releases it.
* **Turn ended, only background tasks left**: the runner waits up to 60 seconds for them, then releases it.
* **Turn still running**: the runner waits until the turn finishes or next waits on its user, then releases it.

A released session resumes at her next message from a fresh clone, without unpushed work. One still on the runner when the window ends is terminated.